S&P - Deterministic Retrieval, a Claude marketplace plugin built by Kensho for S&P Global data, includes a group of tools for company information. They are `get_info_from_identifiers`, `get_company_other_names_from_identifiers`, `get_company_summary_from_identifiers`, `get_company_description_from_identifiers`, `get_competitors_from_identifiers` and `get_business_relationship_from_identifiers`. All six names share the ending `_from_identifiers`, and they are among the plugin's 22 listed tools.